**Q: I'm implementing MCP event polling server-side. Do I need a session store tracking where each client is?**

The protocol doesn't require one. SEP-3415 (Final, created 2026-10-05) makes `events/poll` in the MCP Events extension self-contained: each request supplies the event name, arguments and cursor, so the server holds no protocol-required state per client and can answer without remembering earlier polls. A server SDK MAY keep ephemeral derived state, such as a poll-lease table that drives lifecycle hooks or a ring buffer of recent events for emit-only event types. Neither is needed to answer a poll, both can be rebuilt, and no particular client is owed either one. SEP-3415 is a historical record, so confirm requirements against the current MCP specification.